**No diagnostics line after installing a code intelligence plugin**

Suppose you installed a code intelligence plugin in a Claude Code terminal session and asked Claude to introduce a type error, yet no `Found N new diagnostic issues in M files (ctrl+o to expand)` line showed up. A missing language server binary is the thing to check. Run `/plugin`, open the **Errors** tab, and look for a row reading `Executable not found in $PATH: "<binary>"`, which tells you which binary to install.